**A "pending" MCP server that Claude Code connects anyway**

Seeing a server reported as pending by `claude mcp list` doesn't mean that every kind of session will leave it alone. In a folder whose workspace trust dialog you never accepted, a `claude -p` run connects the project's MCP servers with no question asked, approved or otherwise. An SDK session does the same, provided its `settingSources` option includes project settings; without that, it doesn't load them. The servers affected are those the project defines in `.mcp.json`.